`settings` and `policy` are separate resources in Zoom Phone's granular OAuth scopes, according to the Zoom plugin's scope reference in anthropics/knowledge-work-plugins. The `settings` scopes cover getting and updating phone account settings. The `policy` scopes cover getting account policy details and updating the account policy. All four come in `:admin` and `:master` forms; the `:admin` forms are shown here.

```
Get phone account settings      phone:read:settings:admin
Update phone account settings   phone:update:settings:admin
Get account policy details      phone:read:policy:admin
Update account policy           phone:update:policy:admin
```